`COMPOSE_FILE`, or the `-f` options passed to Docker Compose, must match what originally started the stack whenever you run `docker compose up` on a self-hosted Claude Managed Agents server. If the stack was started with a particular `COMPOSE_FILE` value, use that value again, and if it was started with `-f` options, repeat them. The terminal matters as well. It must have no proxy variables set and no variables of the `ANTHROPIC_`, `CMA_`, or `SSL_CERT_` kind.